Picture subagent work spread over several hosts, all recording to the same journal, while one of the processes crashes and comes back. The journal's store must outlast the restart and must handle those simultaneous writers across machines safely. Claude's Python orchestration mode example, built for local experimentation, uses a local JSON file, which a harness for real workloads would typically swap for such a store. The swap is called durable journaling.